An organization's invites can be selected by whether they are pending, accepted or expired when they are listed through the Claude API. One request may name a single status or several, and an invite qualifies if it matches any of them. The three values are written `"pending"`, `"accepted"` and `"expired"`. They go in the repeatable `statuses[]` query parameter of `GET /v1/organizations/invites`, known as List Invites.